**We have acceptance criteria signed off on paper. How do they become something that actually scores the agent?**

Anthropic's forward deployed engineers recommend turning the acceptance criteria, which cover everything approvers will judge the agent on, into graders of two kinds. Where an answer can be matched, a code-based check does the grading. For judgment calls, a model scores the output against a rubric drafted by subject matter experts (SMEs), and SMEs review a sample.

The engineers typically weight the graders by what an error costs. They note that in most regulated workflows, a missed error matters far more than a false alarm.